A platform team lead has agents fixing broken builds overnight with nobody watching. She wants everything about those agents inside her own environment and had been planning to assign engineers to build that system in-house.

Anthropic gives this situation as its reason for self-hosted Claude Managed Agents, announced in private beta on November 12, 2026. According to Anthropic, agents have become more capable and are taking on more critical work, such as fixing broken builds, testing releases, triaging alerts, and working through bug backlogs. They run unattended on code and need access to internal systems. For agents with that level of access, some teams want the whole service in their own environment, not just the sandbox where the agent's code runs.

Before this release, Anthropic says, that meant building the platform themselves. The lead can now request access through her Anthropic account team.